**Q: Status of Claude's enterprise-managed authorization as of late August 2026? Which connectors?**

In an update dated August 24, 2026, Anthropic said that enterprise-managed authorization, which provisions MCP (Model Context Protocol) connectors through an organization's identity provider, was generally available. The update added support for Datadog, Notion, and Slack. Those joined the existing support for Asana, Atlassian, Canva, Figma, Granola, Linear, and Supabase, which brings the named providers to ten. Exa, Miro, and Zoom were listed as coming soon at that date.